Some hosts for a self-hosted sandbox provide no shell, so an agent running there may find that bash reports itself as not available. For that case, Claude is told to "do the work with read, write, edit, glob, and grep". The condition matters: the switch to those five tools applies if bash reports that it is unavailable. This instruction closes the system prompt of the claude-quickstarts webhook-demo agent, defined in `managed-agents/self-hosted-sandboxes/webhook-demo/agents/webhook-demo.md`.